**Claude Mythos 5.2 or Claude Fable 5.2?**

A developer building an assistant for a network security team sees two names near the top of the Claude lineup. She assumes the one with restricted access must be stronger and wonders how to get it.

Claude Mythos 5.2 (`claude-mythos-5-2`) has the same capabilities as Claude Fable 5.2 (`claude-fable-5-2`). They differ in availability. Claude Mythos 5.2 is available only to organizations verified through Anthropic's verification programs, such as the [Cyber Verification Program](https://support.claude.com/en/articles/14604842). Claude Fable 5.2 is Anthropic's most capable model open to all customers.

Her next step depends on her organization's status. If it has been verified through one of those programs, she can use `claude-mythos-5-2`. Without that verification, Claude Mythos 5.2 isn't available to her, and she can build on `claude-fable-5-2`, which has the same capabilities.